`"allow"` is the one value of `evaluated_permission` that makes the basic Claude Managed Agents (beta) loop for dynamic workflow runs execute a custom tool. In Python a guard on the `agent.custom_tool_use` case enforces it, and `call_tool` is a function you write:

```python
match event.type:
    case "agent.custom_tool_use" if event.evaluated_permission == "allow":
        result = call_tool(event.name, event.input)
```

A call evaluated as `ask` pauses for confirmation, misses this guard and waits indefinitely. Add a separate branch to answer those calls, denying them when the client is unattended. That branch must never approve everything, which would turn `always_ask` into always allow.